The AI Tool Handoff Summary is the report that the `ai-tool-handoff` skill produces for each document category it hands to a bulk contract-review tool. The skill belongs to the corporate-legal plugin in Anthropic's claude-for-legal repository. Its template opens with three fields: the tool used (Luminance or Kira), the number of documents processed, and the clause types targeted for extraction. A QA part and a Results part follow.

```markdown
## AI Tool Handoff Summary — [Category]

**Tool:** [Luminance / Kira]
**Documents processed:** [N]
**Extraction targets:** [clause types]
```